Rahul Sengottuvelu, Ramp's CTO, said on Office Hours with Boris Cherny that his coding setup had become increasingly background heavy. Most of his sessions gather information, for example why memory is spiking on a service, and he fans out many of them. Local Claude Code he usually keeps for hands-on programming, closer debugging, or when he needs more services or context on his computer. He pointed to Ramp's many services, which can quickly make multiple local dev instances a constraint, and said he thinks the latest models need much less hand-holding.